A new office manager at a law practice inherits years of shared documents and is told that only some are tracked in the firm's Rockhopper workspace. He needs to find out which ones are, which are not, and how to add the missing ones. This matters because Rockhopper MCP, the connection between Rockhopper and an AI assistant listed in the Claude marketplace, works on enrolled files, meaning files added to the workspace from Microsoft OneDrive, SharePoint or Google Drive. Its tools for finding and enrolling files include `list_files`, `search_files`, `search_drive_files`, `list_unenrolled_files` and `enroll_file`. The last two names match his remaining tasks of seeing what is not yet enrolled and enrolling it.